After shipping a new rule to a dairy cooperative's Claude screening server, a developer wants independent confirmation that the blocks really took effect. Grepping the server's own log shows only what the server intended to do.

Anthropic keeps its own record. With Inference hooks, available only to Claude Enterprise organizations, the organization's AI security server returns an allow or deny verdict for each governed request, and every denial is recorded as a compliance activity of type `inference_hooks_request_denied` in the Activity Feed. The developer looks for activities of that type; each one carries the `reference_id` the server returned.

One gap matters when reading the feed. If sustained webhook failures trip the circuit breaker, Anthropic stops contacting the server and records no per-request Inference hooks activities until it resets. A single `inference_hooks_circuit_breaker_tripped` activity is then the feed's only record of that window.